**Migrating my chunked documents to search results**

*Our pipeline was built around custom content documents in Claude's Citations feature, where we supply the chunks ourselves. If we move to `search_result` blocks, do I have to rethink how citations map onto our chunks?*

The mapping carries over, because the two share one citation model. You supply the text blocks, and a citation refers to a range of those blocks, identified by block index.

With search results in the Claude Messages API, your chunks become the text blocks of the result's `content` array. A citation of type `search_result_location` reports `start_block_index` (0-based, inclusive) and `end_block_index` (exclusive), and `cited_text` holds the full text of that range. The citation also repeats the `source` and `title` you gave the result. Small chunks produce narrow citations, while a single combined block is always returned whole.